**Q: Were the people who came to Anthropic's Claude SMB Tour mostly brand new to Claude?**

Many of them were not. According to Lina Ochman, Anthropic's Head of U.S. SMB, writing on September 10, 2026, many attendees of these small business workshops already used Claude chat daily. What they hadn't tried was Claude Cowork, skills, or connectors. Some attendees also described the difficulty of keeping up: they told Anthropic that features arrive faster than they can track, and that any training they write for their team goes stale almost immediately. Ochman took these reports as confirmation that AI fluency, the ability to understand and use AI well, was a barrier for small businesses.